**Review comments: a Claude Tag plan for a migration channel**

*Plan under review: add Claude to the migration channel with Claude Tag, tell it to "help with the migration," and turn automatic replies off if it gets chatty.*

**1. Name the outcome.** "Finish the migration by quarter end" fits the standing-responsibility shape called owning an outcome, as would keeping a queue under a day old. Claude watches what affects the result, acts on the parts it can move, and brings you anything needing a decision along with a recommendation.

**2. Plan for rotation.** This work runs for months and people will change. Add continuity through change to the job: Claude remembers decisions and their reasons, answers "where did we land on this," and notes when a new proposal contradicts an earlier call.

**3. Hand over a written process.** Document the standard process and give it to Claude with automatic replies on. Claude saves the job to the channel's notes. When it behaves as intended, add it to the channel's instructions from the **Configure** link, since instructions outrank memory.

**4. Say what merits an untagged reply.** Adapt this pattern, which Claude saves to the channel's notes and weighs before replying:

```
@Claude remember for this channel: when someone posts an account name or asks about an open item, reply even if nobody tagged you. Stay out of scheduling and social chatter.
```

**5. Know what the off switch does.** Sending `@Claude only respond when someone @-mentions you.` changes **Respond automatically** for everyone in the channel, and Claude confirms it. That setting also appears in the channel's settings. Where the organization limits who can change them, ask whoever manages Claude Tag for the channel.